Describing servers to the MCP Inspector takes the format that MCP client configs already use. A stdio server is given as `command`, `args` and `env`, while an HTTP server is given as `type` and `url`, and per-server Inspector settings go into the same entry. Both file kinds, the writable catalog (`--catalog`) and the read-only config (`--config`), collect these entries by name under an `mcpServers` object.

```json
{
  "mcpServers": {
    "remote": {
      "type": "http",
      "url": "https://api.example.com/mcp",
      "protocolEra": "modern",
      "modernLogLevel": "info",
      "headers": { "X-Tenant": "acme" },
      "roots": [{ "uri": "file:///Users/me/project", "name": "project" }]
    },
    "local": {
      "command": "node",
      "args": ["build/index.js"],
      "env": { "API_KEY": "..." }
    }
  }
}
```